Retrieve Message Batch results can be called on the Claude API with curl at the host `api.anthropic.com`. The command below places the batch ID, stored in `$MESSAGE_BATCH_ID`, in the URL path. It sets the `anthropic-version` header to `2026-10-21` and passes the API key from `$ANTHROPIC_API_KEY` as a bearer token in the `Authorization` header. The response is the batch's results, streamed as a `.jsonl` file.

```bash
curl https://api.anthropic.com/v1/messages/batches/$MESSAGE_BATCH_ID/results \
    -H 'anthropic-version: 2026-10-21' \
    -H "Authorization: Bearer $ANTHROPIC_API_KEY"
```